A grant-writing consultant named Owen wants to package his method for drafting funding proposals so that clients can use it inside Claude. He has no server and no product to connect, and he assumes that means he has too little to ship.

He has enough for a Claude plugin, the package people add once to bring a product or workflow into Claude. A plugin can hold four kinds of pieces: an MCP connector that reaches a product or data, skills that teach Claude a workflow, an MCP App that shows interactive UI in the conversation, and commands and agents. These go together in any combination, and a plugin with just one of them counts as complete.

Owen can build a plugin containing only skills that describe his proposal process and leave the other three pieces out.